**Q: Which gateways and WAFs can act on MCP headers?**

SEP-2243 (created 2026-02-04, Final), which exposes Model Context Protocol routing data such as `Mcp-Method` and `Mcp-Name` as HTTP headers on the Streamable HTTP transport, names two groups of products that support header-based processing.

For authorization, it lists Kong, Tyk, AWS API Gateway, Google Cloud Apigee, Azure API Gateway, NGINX, Apache APISIX and Istio/Envoy.

For web application firewalls (WAFs), it lists Cloudflare WAF, AWS WAF, Azure WAF, F5 Advanced WAF, FortiWeb, Imperva WAF, Barracuda WAF, ModSecurity, Akamai and Wallarm.

These lists come from the design as it was accepted. Protocol changes made after finalization appear in the current MCP specification and its changelog, not in the SEP.